# Questions and answers: what Claude apps gateway and its clients send to Anthropic

Claude apps gateway is a service that an organization deploys between developers' Claude Code CLIs and its upstreams, the providers that serve model requests.

**Does the gateway process report telemetry to Anthropic?**
No. The process is the Claude Code CLI running `claude gateway`, under the third-party rules that also apply to Amazon Bedrock and Google Cloud's Agent Platform deployments. Versions before v2.1.227 did send startup telemetry and one boot-time `HEAD` request.

**Which terms cover prompts and completions when the Anthropic API is an upstream?**
The organization's existing data-handling agreement applies to that inference path.

**When does the CLI stop sending error reports?**
It stops while signed in to a gateway. It also stops any time its model requests target an endpoint that is not Anthropic's first-party API, with Amazon Bedrock and a custom `ANTHROPIC_BASE_URL` as examples.

**Where do survey ratings go?**
They are not sent to Anthropic during a gateway sign-in, because the CLI disables the rating upload along with its analytics streams.

**What happens if a developer agrees to share a transcript?**
Answering Yes on a survey's transcript-share prompt saves a file on the developer's machine under `~/.claude/feedback-bundles/` instead of uploading it to Anthropic.

**Can someone guess a sign-in code?**
The `user_code` entered on the `/device` verification page lasts 10 minutes and is one of 20⁸ values, about 2.56×10¹⁰, since it draws 8 characters from a 20-character alphabet.